**Q: Which includes does Zoom Meeting SDK authentication need on Windows, and how does the program shut down cleanly?**

The authentication example in the Zoom plugin for Claude, published in Anthropic's knowledge-work-plugins repository, includes `windows.h`, `zoom_sdk.h` and `auth_service_interface.h` alongside standard C++ headers, and it uses the SDK's namespace:

```cpp
#include <windows.h>
#include <zoom_sdk.h>
#include <auth_service_interface.h>

using namespace ZOOM_SDK_NAMESPACE;
```

Cleanup takes two calls at the end of `main`. The example first destroys the auth service, held in the `IAuthService` pointer `g_authService`, if that pointer is set. It then calls `CleanUPSDK()`, which is spelled with a capital "UP":

```cpp
if (g_authService) {
    DestroyAuthService(g_authService);
}
CleanUPSDK();
```